A Zoom App's OAuth flow needs a random verifier and a challenge derived from it. In Node.js, 32 random bytes written as hex make the verifier, and hashing it with SHA-256 and outputting `base64url` makes the challenge:

```javascript
const verifier = crypto.randomBytes(32).toString('hex');
const challenge = crypto.createHash('sha256').update(verifier).digest('base64url');
req.session.codeVerifier = verifier;
```

The last line keeps the verifier in the server-side session. These two values form the PKCE (Proof Key for Code Exchange) pair as the partner-built Zoom plugin's security guide for Zoom Apps builds it.